**Matching citations to fields when Claude splits a line across blocks**

A field name and its value can arrive separately in a Claude API response that was prompted for one cited line per field. For example, `"grass_color: "` may be uncited, `"green"` may follow with citations, and `"\nsky_color: "` may open the next line. In other cases the cited piece is an entire line. To handle both shapes, concatenate the `text` blocks in sequence and break at each newline character. Then give each resulting line the `citations` of any block that contributed text to it.